One shared filter for "events to ignore" seemed like good hygiene in a carpentry cut-list planner, whose client catches up on past agent activity and then follows it live. The two phases need different filters, though.

In a Claude Managed Agents reconnect, the history from `events.list()` can include events that are still queued, recognizable by an empty `processed_at`. The history loop skips them, because the stream sends them once they are processed. Recording such an ID early would make the live loop discard the processed version as a duplicate. The live stream can carry live previews, which have no `id` to deduplicate on, so that loop skips those instead. In TypeScript:

```ts
const stream = await client.beta.sessions.events.stream(session.id)

for await (const event of client.beta.sessions.events.list(session.id)) {
  if (!event.processed_at) continue // still queued
  // record event.id, then handle the event
}

for await (const event of stream) {
  if (!('id' in event)) continue // live preview
  // dedupe by ID, then run the terminal checks
}
```